Responsibility for a manuscript or funding submission stays with the scientist, regardless of how the content was produced or how much AI contributed. Ahead of submitting AI-assisted work, the scientist should personally read the journal's or funder's AI policy, then make the required disclosure in the location the policy specifies. Lesson 21 of Claude Academy's beta course AI Fluency for Scientists gives this advice.